**Q: I switched on the package manager and MCP options in my restricted environment, hoping `web_fetch` would reach more sites. Nothing changed. Bug?**

This is the expected behavior. A `limited` cloud environment in Claude Managed Agents (beta) has three networking settings: `allowed_hosts`, `allow_package_managers` and `allow_mcp_servers`. The last two add no hosts for web search and web fetch, so enabling them gives those tools nothing new.

`allowed_hosts` is where you name hosts. It opens the ones you list to code in the sandbox for any request, with Go's module services as the exception. List the site that `web_fetch` needs there, keep the list to what the agent requires, and return the other two settings to `false`. The exception is an environment whose `packages` setting lists packages, which requires `allow_package_managers` to be `true`.